**There's a trick I picked up years ago: put the first few words of Claude's answer in as the last message so it continues from there. Does Claude Sonnet 5.6 go along with that?**

No. The technique is called prefill: the conversation you send ends with an assistant turn that you wrote yourself. Claude Sonnet 5.6 doesn't allow it, and a Messages API request whose `messages` (`Messages` in the C# and Go SDKs) ends with a prefilled assistant turn can return a 400 error.

The rule concerns how the list ends, so look at the last entry that your code appends. Take out the prefilled assistant turn before sending the request to `claude-sonnet-5-6`. In Python, a list like this one follows the rule:

```python
messages=[{"role": "user", "content": "..."}]
```